**Cutting a $20 allowance after $6 has been used**

Consider a Claude Managed Agents (beta) session created with a cap of `"2000"` cents that has consumed exactly $6 at list rates. Reducing the cap to `"1000"` ($10) is allowed, because budgets can shrink as well as grow through a session update. Requests for `"600"` or `"500"` are refused, as neither exceeds what was already spent. The refusal is a 400 error with the message `budget.max_list_cost must be greater than the session's consumed list cost`.